New hires at a furniture design firm on Claude Enterprise receive a welcome email that lists what their team's group is allowed to do. Since the last SDK upgrade, the email says the group has no roles at all.

The script reads two fields that API version `2026-10-21` no longer returns, and newer SDK and CLI releases send that version by default. No error marks the change. For RBAC (role-based access control) groups, create, list, retrieve and update responses carry `role_ids` in place of `roles`. For RBAC roles, list and retrieve responses carry `display_name` in place of `name`. In Python, on parsed JSON:

```python
ids = group["role_ids"]        # was group["roles"]
label = role["display_name"]   # was role["name"]
```

Claude Enterprise organizations call these endpoints with a scoped key that the primary owner creates in claude.ai, and custom-role reads use the `read:members` scope.